`/litigation-legal:demand-received [path]` and `/litigation-legal:subpoena-triage [path]` are the commands for triaging inbound documents in Anthropic's `litigation-legal` plugin. `demand-received` takes an inbound demand letter and provides an options analysis, a portfolio cross-check and a hand-off to matter intake or demand intake. `subpoena-triage` classifies a subpoena, covers scope, burden and privilege, and produces an objections framework and a compliance plan.